**Can I nest coordinators?**

*My plan is a top-level agent that delegates to a research lead, which has its own team. Can the lead go on the top agent's roster, or into its workflow list instead?*

Neither placement is allowed. In Claude Managed Agents (beta), an agent with `multiagent` set can't be put on another agent's roster, the set of agents a coordinator delegates to. It also can't be listed in another agent's `workflows.predefined_agents`, the agents available to dynamic workflow runs.

The restriction covers either type of `multiagent` block, including `multiagent_20261001`, so switching types isn't a way around it. Your research lead has its own team and so has `multiagent` set. Any agent you want to roster or list must be one without that block.